Vaults store the credentials that Claude Managed Agents sessions need for third-party services, and the credentials are held per user. Using them takes two steps. First comes registration, which happens once. Then, when you create a session that needs the user's credentials, you reference the vault by its ID. Later sessions for that user reuse the same registration.